# Decision guide: does the Zoom Cobrowse SDK fit, and which distribution should you use?

The Zoom Cobrowse SDK provides co-browsing, in which support agents view a customer's web page. Four questions, answered from the `zoom-cobrowse-sdk` skill in the partner-built Zoom plugin (anthropics/knowledge-work-plugins), settle much of the planning.

**How many people will be in one session?** According to the skill, a session holds a single customer and no more than 5 agents. Exceeding the agent count returns error 1013 (`SESSION_AGENT_COUNT_LIMIT`), while exceeding the customer count returns error 1012 (`SESSION_CUSTOMER_COUNT_LIMIT`). A design that puts two customers in one session does not fit.

**How is the page built?** Check whether the parts that agents need to see rely on Web Components, Shadow DOM, WebGL, HTML5 Canvas elements, Canvas-rendered PDFs, or audio and video elements. None of these is synchronized.

**What must stay hidden from agents?** Privacy masking hides chosen fields from the agent. It can handle form inputs, select elements and text nodes. Links and `<img>` elements fall outside what it supports.

**Who builds the agent interface?** The answer determines the distribution method, and with it whether you need BYOP, short for Bring Your Own PIN.

| Method | Suited to | Agent integration | BYOP |
|---|---|---|---|
| CDN | Most use cases | Zoom-hosted iframe | Not required; PIN is automatic |
| npm | Custom agent UI, full control | Custom npm integration | Required |

If the Zoom-hosted iframe is acceptable, take the CDN route and let the PIN be generated for you. Teams that want npm have no choice about BYOP mode: it is mandatory.